**Q: My Claude Tag attach request comes back 403. How do I tell which kind of 403 it is?**

Read `error.details.error_code` in the response body. The Attach Bundle endpoint of the beta Claude Tag API, `POST /v1/organizations/claude_tag/bundles/{bundle_id}/targets`, has four specific errors, and all of them use HTTP status 403:

- `api_key_scope_missing`
- `claude_tag_writes_not_enabled`
- `compliance_configuration_restricted`
- `organization_level_scoped_api_key_required`

Because these four share one status, the status code alone can't tell them apart, so log or branch on the `error_code` value. The endpoint can also return the Claude API's general HTTP errors, as any method can, so your error handling should cover cases outside this list.